**Client registration for Claude Code gateway sign-in**

Client registration is the first step in letting developers sign in to an LLM gateway with company accounts, a feature of Claude Code v2.1.347 or later. The administrator registers Claude Code with the identity provider as a native or public client and copies the resulting client ID. An existing client registered for Claude Desktop shouldn't be reused: registering another one for Claude Code makes it possible to turn off each app's sign-in separately.